**From one finished eval case to one JSON object**

Say an eval case for a Claude-powered app passed, scored 7.2 on quality and 3.0 on verbosity, and took 12.4 seconds on `claude-opus-5-6` with 1200 input tokens and 480 output tokens. During hill-climbing (`/claude-api hillclimb`, repeated rounds of change and rerun), all of that goes into a single object:

```json
{"prompt_id": "case_17", "rep": 0, "prompt": "...full prompt text...", "tags": ["topic-a", "hard"], "grade": {"pass": 1, "quality": 7.2, "verbosity": 3.0}, "explanation": {"quality": "Cites two sources; balanced."}, "model": "claude-opus-5-6", "latency_s": 12.4, "tool_calls": 2, "web_searches": 1, "usage": {"input_tokens": 1200, "output_tokens": 480}}
```

The object becomes one line of that round's `results.jsonl`.